**Q: I've been happily adding remote MCP servers to Claude for different bits of work, and now my list is a jumble. Is there a recommended way to keep it sensible?**

Organize them by purpose or by project. Each entry is a Custom Connector, Claude's link to a remote MCP (Model Context Protocol) server hosted on the internet, and because Claude can be connected to multiple servers simultaneously, the list can grow. Arranging by purpose means thinking in terms of what a server does, such as project management, documentation or code repositories. Arranging by project means thinking in terms of which piece of work it serves. Either approach aims at clarity. Your configured connectors appear under "Connectors" in Claude's settings sidebar.